**Q: Here's something I keep running into: a statistic that was accurate years ago gets passed around as if it's current. Does the fact-check command in Anthropic's research agent demo look for that sort of thing?**

It is set up to. The `/fact-check` command of the research agent in anthropics/claude-agent-sdk-demos includes a context analysis step, the fourth of its five steps, and that step poses three questions for Claude to consider about the claim. One asks whether outdated information is being presented as current, which is the case you describe. The other two ask whether the claim is missing important context and whether caveats are being omitted. The command's report template also ends with an IMPORTANT CONTEXT section for any context needed to fully understand the finding.